**Q: My marketing claims review has citations marked `[settled]`, `[verify]` and `[verify-pinpoint]`. What's the difference?**

The marketing-claims-review skill in Anthropic's claude-for-legal product-legal plugin uses those three tiers for citations drawn from model knowledge, in place of one blanket "verify" tag. `[settled]` marks stable, well-known statutory and regulatory references unlikely to have changed, such as FTC Act § 5 or Lanham Act § 43(a) as a concept; these still need verifying before copy is approved, at lower priority. `[verify]` covers items such as specific FTC enforcement actions, NAD decisions, state UDAP statutes, sector-specific rules, platform policies, case holdings, thresholds and effective dates. `[verify-pinpoint]` marks pinpoint citations, such as a specific subsection letter.